A final-block breakpoint, meaning `cache_control` set on the last block of each Claude Messages API request, keeps prompt caching effective in a growing conversation provided every turn adds fewer than 20 blocks. Earlier content does not change, so the backward search from the breakpoint reaches the previous write. Take a first request of 10 blocks that writes an entry at block 10. The next request has 15 blocks: it hits the cache at block 10, processes blocks 11 through 15 fresh, and writes an entry at block 15.